L7 REST rules are what the OpenShell Policy Advisor guide (NVIDIA, v0.1.2) prefers for REST APIs, because the gateway's prover can describe the change precisely: which method was added on which path. Proposals against hosts where no credential is in scope can auto-approve, but auto-approval is opt-in through `proposal_approval_mode`, whose default is `manual`. The fleet-wide setting is:

```
openshell settings set --global proposal_approval_mode auto
```

Any credentialed reach or capability change goes to human review by design.